**If I spot an error in Community Funding NZ and report it, a human looks at it before the record changes, right?**

Right. All Too Human states that everything submitted through Community Funding NZ's feedback tools is reviewed by a person before it changes anything, so a report does not alter the database of New Zealand grant funders on its own.

Flagging a wrong detail is one of three kinds of feedback that the plugin accepts. You can also report how an application went, or suggest a funder that the database is missing. The same human review applies to all three kinds of submission.